**Q: A teammate gave me a review list for claude-api skill eval reports: chart ticks, diff drawers, transcript bubbles, metric columns. Mine came from `build-report-lite.mjs`. Does all that apply?**

Most of it doesn't. The checks on the Summary chart, the diff drawers, the Transcripts tab and the Eval table are for the full viewer, which `build-report.mjs` produces.

For the lite report, open `report.html` and confirm two things:

1. The header's variant count and case count match what you ran.
2. Every per-variant column shows numbers rather than blanks.

If a column is blank, either the runner's `grade` output isn't in the `{metric_id: number}` dict form, or every rep (repeated run) had a non-ok `status`.